# Worked Example: Sorting Four Claude API Beta Error Details

Suppose a developer has logged four error details objects returned by beta requests to the Claude API and wants to know what each one says.

**Entry A**

```json
{ "error_code": "credential_auth_required" }
```

This is a `BetaCredentialAuthRequiredErrorDetails` object, from an HTTP 400 error. A credential update omitted the secret, and it either changed a setting in `auth` or let the credential match a request that it had not matched before.

**Entry B**

```json
{ "error_code": "cmek_operation_unsupported" }
```

CMEK refers to customer-managed encryption keys. The type here is `BetaCMEKOperationUnsupportedErrorDetails` and the status is 400. The request is not supported for an organization that uses such keys.

**Entry C**

```json
{ "error_code": "cmek_not_ruled_out" }
```

Entry C resembles Entry B and also comes with status 400, but its type is `BetaCMEKNotRuledOutErrorDetails`. The reference describes it this way: "The request is not supported for an organization that may use customer-managed encryption keys." The word "may" is the difference from Entry B.

**Entry D**

```json
{
  "credential_id": "apc_...",
  "error_code": "credential_already_exists"
}
```

Only this entry has a second field. `BetaCredentialAlreadyExistsErrorDetails` includes `credential_id`, a string identifier for a credential that begins with `apc_` (shortened here). `BetaCredentialHostInUseErrorDetails`, whose code is `credential_host_in_use`, includes the same field.

Entries A, B and C share status 400, so the developer tells them apart by `error_code`.